**How the Python gRPC client in `src/cmapolicy/_proto/` is produced**

The Python gRPC client that sits in `src/cmapolicy/_proto/` is generated code. It belongs to the openshell-policy reference in anthropics/claude-quickstarts, which shows how to sign and prove a ceiling on the network access of Claude Managed Agents sessions in NVIDIA OpenShell sandboxes. The client is built from four protocol definition files that the repository copied from NVIDIA OpenShell at tag `v0.1.2`. The script that does the generation is:

```
scripts/gen-proto.sh
```